`tunnel.id` and `tunnel.domain` on Helm, like `TUNNEL_ID` and `TUNNEL_DOMAIN` in a Docker Compose `.env`, carry the ID and domain of an MCP tunnel in Claude Enterprise. When you reuse files for the tunnel that replaces a compromised one, change them once the Owner has created the new tunnel and before installing. Helm has a third setting: point `tunnel.connectTokenSecret` at the Secret of the new connect token. Files from a tunnel whose banner said "This is a beta tunnel" aren't reused.